Work on Stage 3: Build begins, through its plan mode play, when a requirements and design spec is accepted, and a person always makes that decision. The product owner chooses whether the spec and its underlying intent move forward, bringing in a technical lead whenever the organization treats the change as higher risk. This human gate closes the Design stage in Anthropic's AI-native SDLC playbook for the software development lifecycle.